**Users of my MCP server often set `"alwaysLoad": true` in Claude Code, but I have one tool I'd rather keep out of their context until it's needed. Can I opt it out?**

In some setups. Add `"anthropic/alwaysLoad": false` to that tool's `_meta` object, which needs Claude Code v2.1.285 or later:

```json
"_meta": {
  "anthropic/alwaysLoad": false
}
```

The tool then remains deferred, loading only through tool search, even when the user's configuration has `"alwaysLoad": true` for your server. This holds for three delivery routes: the server is passed with `--mcp-config`, an Agent SDK application supplies it, or a plugin provides it. For a server added any other way, the user's `"alwaysLoad": true` wins and your tool loads upfront.